**Setting up an A4 page with fonts**

The pair 595 and 842 gives an A4 page in the invoice example of "PDF Processing Advanced Reference", the pdf skill reference of Anthropic's claude-agent-sdk-demos research agent. Before anything is drawn, the example makes a new document and embeds a regular and a bold font. After adding the page, it asks for the page's dimensions so that later drawing can be placed relative to them.

```javascript
const pdfDoc = await PDFDocument.create();
const helveticaFont = await pdfDoc.embedFont(StandardFonts.Helvetica);
const helveticaBold = await pdfDoc.embedFont(StandardFonts.HelveticaBold);
const page = pdfDoc.addPage([595, 842]);
const { width, height } = page.getSize();
```

These calls rely on `import { PDFDocument, rgb, StandardFonts } from 'pdf-lib';`, the JavaScript library pdf-lib.